A newsroom's archive-tagging agent raises its effort and gains a tool once per session. The developer bundles both changes into the request that triggers compaction, reasoning that the history is about to shrink anyway.

That is one request too early. The triggering request still carries the whole conversation and writes it to Claude's prompt cache again. Anthropic measured long issue-triage sessions that went from low to default effort and added one tool, on an earlier model that doesn't run the prefix check:

| When the changes were made | Cost per session |
| --- | --- |
| Mid-session | $0.95 USD |
| On the request triggering compaction | $0.92 USD |
| On the first request after it | $0.75 USD |

Accuracy stayed within run-to-run noise. On a model that runs the prefix check, editing `tools` can return a 400 error, so the tool is added in a message instead (beta).